Suppose a background search run as an async tool has not returned its final result, and your Claude API message thread hits its token trigger without getting a summary. Drafting one yourself and opening a new thread from it would strand the search, since its remaining results would have no matching call. Resend the request unchanged or drop `thread` and send the entire conversation, because both keep the call. If the response stopped with `"refusal"`, drop `thread`. The situation is a `compaction` block with `content` of `null` under threshold compaction (beta).